# Test plan for a Messages API integration that uses Claude web search

This plan covers an assistant built on `claude-opus-5-6` with the web search tool in its `tools` list. The API executes the searches itself: Claude decides from the prompt when one is needed, receives the results, may search again within the same request, and closes the turn with a cited answer. Tests should therefore allow for zero, one or many searches per call.

**Test 1: model support.** Before the suite runs, read `capabilities.server_tools.web_search.supported` from the Models API for each configured model. The value shows whether that model accepts the tool.

**Test 2: prompts that should lead to a search.** Use a question about this week's news, a current exchange rate, a game score, a company detail that may have changed, and an explicit "look this up" request. Check that the final response includes citations.

**Test 3: prompts that should not.** Send a greeting, an algebra problem, a question on a science fundamental, a coding concept, a request for a poem, a brainstorming prompt and a pasted paragraph to analyze. With stable knowledge or content already supplied, `claude-opus-5-6` answers directly even though the tool is present.

**Test 4: a model without programmatic tool calling.** If the configuration can select one, send it this entry and expect a 400 error that names the missing setting:

```python
{"type": "web_search_20260318", "name": "web_search"}
```

Then repeat with the setting that such models require on `web_search_20260209` and later:

```python
{"type": "web_search_20260318", "name": "web_search", "allowed_callers": ["direct"]}
```